`response.stop_reason` decides what a Python manual streaming tool loop on the Claude API does next, and a safe loop tests it in a fixed order before running anything. It continues on `pause_turn`, raises on `schema_enforcement_failed`, breaks on `end_turn`, `refusal` or a response without `tool_use` blocks, raises on `max_tokens`, and raises on any remaining value other than `tool_use`.

```python
# inside `while True:`, after response = stream.get_final_message()
if response.stop_reason == "pause_turn":
    messages.append({"role": "assistant", "content": response.content})
    continue
if response.stop_reason == "schema_enforcement_failed":
    raise RuntimeError("output never matched the schema")
tool_uses = [b for b in response.content if b.type == "tool_use"]
if response.stop_reason in ("end_turn", "refusal") or not tool_uses:
    break
if response.stop_reason == "max_tokens":
    raise RuntimeError("tool input truncated; retry with a higher max_tokens")
if response.stop_reason != "tool_use":
    raise RuntimeError(f"stopped early: {response.stop_reason}")
```